An agent in Claude Managed Agents (beta) that loses access to an MCP server when its OAuth access token expires may be using a vault credential with no auto-refresh. That setup is valid when an access token is all you have and it can't be refreshed. For continued access, Anthropic must be able to post a `refresh_token` grant to a `token_endpoint`. That field belongs in the `refresh` block of the `mcp_oauth` credential, and including the block turns auto-refresh on.